**Q: Zoom Meeting SDK meeting number: any format restrictions?**

Yes: `meetingNumber` must be digits only. That rule comes from the Meeting SDK Signature Playbook in the Zoom plugin, a partner-built Claude plugin for Zoom integrations kept in the anthropics/knowledge-work-plugins repository on GitHub. A value containing spaces, dashes or any other non-digit character breaks the rule, so remove those characters before using it. The same number appears in the signature payload under the field `mn`, and the playbook lists a wrong `mn` format among the common causes of an "Invalid signature" failure.